A language-tutoring app looks up words in its own dictionary service for the agent. Its code collects each lookup request, waits until the agent has fully stopped, and only then replies. That wait is unnecessary in Claude Managed Agents (beta). The lookup is a custom tool, one the app runs itself, and for an allowed call the app can send `user.custom_tool_result` as soon as the `agent.custom_tool_use` event arrives, without waiting for `session.status_idle`.

After making the change, the developer will see something that looks like a repeat request. In a session without async tools, the session still emits `session.status_idle` with a `requires_action` stop reason for that call. The client can ignore it. Should the code reply again, the server accepts the second result for the same call, but that result has no effect, so a second send also cannot be used to correct the first definition.